**Still prompted despite an `Artifact` allow rule**

You allowed the `Artifact` tool in Claude Code, yet a prompt shows up when Claude makes a minor change to the file behind an artifact (a live page on claude.ai) and publishes it. The reason is the file edit: if Claude needs your approval to edit that file, the allow rule does not supply it, so Claude Code asks before the change is published. This happens in two permission modes, `acceptEdits` and Manual, for instance with a project file in Manual mode.